**I added OTEL_SERVICE_NAME to my project's settings file, but my local Code tab sessions in Claude Desktop don't use it. Bug?**

It's expected behavior. In local Code tab sessions, Claude Desktop sets both `OTEL_SERVICE_NAME` and `OTEL_RESOURCE_ATTRIBUTES` itself. If no managed source sets either variable, Claude Code ignores them when they appear in user, project or local settings files.

To get your own labels on that telemetry, ask an administrator to set the variables in the `env` block of a Claude Code MDM policy or managed settings file. That works when the policy or file has no `policyHelper` key and you run Claude Desktop v4.20458.0 or later with a Claude account.